What does a particular custom role let people do in a Claude Enterprise (claude.ai) organization? With an Enterprise Admin API key scoped to `read:members`, you can answer that through the Admin API's read-only custom-role endpoints. List the roles, read the one you care about, then request its permissions:

```
GET /v1/organizations/rbac_roles
GET /v1/organizations/rbac_roles/{rbac_role_id}
GET /v1/organizations/rbac_roles/{rbac_role_id}/permissions
```

The last request is the one that shows what the role grants.